**Q: Why is my orchestrator sending a stop signal when its poller loop ends? The container it launched is supposed to handle stopping. (Claude Managed Agents, self-hosted)**

That is `auto_stop` at work: with it on, the mid-level work poller posts a stop signal after its iterator exits. When the container you launch for a work item owns the stop call, switch it off in the orchestrator. Python takes `auto_stop=False` on `client.beta.environments.work.poller(...)`. Go needs the value wrapped:

```go
poller := environments.NewWorkPoller(ctx, client, environments.WorkPollerOptions{
    EnvironmentID:  environmentID,
    EnvironmentKey: environmentKey,
    AutoStop:       param.NewOpt(false),
})
```

Ending the loop on an empty queue is a different setting, `drain`, which you can combine with this one.